**`tools` versus `type: "custom"` on Claude Platform**

The Messages API and Managed Agents handle tool definitions differently. With the Messages API, an application lists its tools in the request's `tools` parameter, and after running a tool it returns the output to Claude as a `tool_result` block. With Managed Agents, the developer declares each tool on the agent itself, setting its `type` to `"custom"`, and every call to that tool reaches the application as an `agent.custom_tool_use` event.